**The product slogans I get from a language model always use the most predictable words. Is there a concept for how adventurous the word choice is?**

The term you want is temperature. It is a parameter that governs how random a language model's predictions are while it generates text, and it isn't unique to Claude. Adjusting it lets you encourage the model to try rare, uncommon or surprising words and sequences, so that it does not only pick the likeliest prediction at each step. For slogans that feel predictable, the direction is up: a higher temperature gives more creative and varied output. A lower one keeps the model on the most probable phrasing and answers.